**Q: I write comparisons of what's driving different currencies. My understanding is that macro-evidence is the FXMacroData skill meant for that kind of work. Correct?**

Yes. Comparative currency research is one of three stated uses for the `macro-evidence` skill in the FXMacroData plugin for Claude; the other two are macro briefs and release context. The skill researches macro releases, currency drivers, policy curves and positioning. It does this using FXMacroData tools and explicit source evidence. Its description in the Claude marketplace reads: "Research macro releases, currency drivers, policy curves and positioning using FXMacroData tools and explicit source evidence. Use for macro briefs, release context and comparative currency research."